**MCP skill limits in Claude Code**

MCP skills are skills that a Model Context Protocol (MCP) server provides to Claude Code. Each server shows up to 100 of them. Separate limits apply to skills that go through Anthropic's security scan: a scanned skill can be at most 16 MiB and can hold at most 512 files. Anthropic scans skills from some claude.ai connectors only, such as third-party Directory connectors added on claude.ai. Skills from servers added with `claude mcp add` aren't scanned.